For an outdoor film festival's chat app, a developer saves only the tool request from each Claude reply and discards the sentence that came with it before replaying the conversation.

On the Claude API, a response whose `stop_reason` is `tool_use` can mix prose with tool calls. This `content` comes from an example `claude-opus-5-6` response:

```json
[
  { "type": "text", "text": "I'll check the current weather in San Francisco for you." },
  {
    "type": "tool_use",
    "id": "toolu_01A09q90qw90lq917835lq9",
    "name": "get_weather",
    "input": { "location": "San Francisco, CA", "unit": "celsius" }
  }
]
```

The follow-up request should not filter that array. It keeps the earlier messages, appends the whole `content` unmodified as an `assistant` message, and then adds a `user` message holding one `tool_result` block, the tool's outcome, for each `tool_use` block.